**Why project activity can be absent from `chat_metrics`**

A member's activity in a project may not show up under `chat_metrics` for a given day even though the member was active. This happens when that person sent a chat message in Chat and Cowork unified on that day: the whole day of their project activity is then reported under `chat_cowork_unified_metrics.chat`. The rule holds for requests with a `project_id` entry in `filter[]` on List User Activity (`GET /v1/organizations/analytics/users`), the Claude API's per-user endpoint for Claude Enterprise organizations.